# Brief for the product designer: two screens for our Claude connector

We are letting people sign up with Claude, currently a Beta Service, while they add our connector. Please mock up the two screens below. Either one might open in a small browser window or in a phone's browser, so include a layout at that size and check that it works.

## Screen A: Continue with Claude page (optional)

When Claude's request includes `idp_hint=claude`, we may redirect straight to Claude's approval page. This screen is for the alternative, where people see our site first.

- It has one button, labeled with one of the allowed phrases.
- It states our product's name. A visitor might come from a plugin (a bundle of connectors and tools) published by someone else.

## Screen B: permission screen (always shown)

Here the person allows an OAuth client, such as Claude, to access their account with us. Three details are required:

| Detail | Whose it is |
| --- | --- |
| Name | The requesting client |
| Host of the `redirect_uri` | The requesting client |
| Email address | The person's account with us |

Keep the email address in the small layout. A browser can be tricked into the wrong account, for instance by an emailed sign-in link, and the address is how the person notices.

## A repeat state for screen B

The allow form carries the ID of the account on display. Our server continues only when that ID matches the account logged in to the browser's session at submission. If it doesn't match, the person gets the login page or sees screen B again for the logged-in account, so the screen can reappear with a different email address.